A freelance bookkeeper who codes on weekends wants a chart of his spending inside the chat of the email agent demo in `anthropics/claude-agent-sdk-demos`. He has the React markup ready, yet nothing in his file says which stored data the chart should draw from.

Under the demo's UI State and Components Specification, a component file has two exports. One is `config`, of type `ComponentTemplate`, with the fields `id`, `name`, `description` and `stateId`. The other is a React component named `Component`. The `stateId` field names the UI state, meaning the persistent data in the database, that the component uses. In TypeScript:

```typescript
import { ComponentTemplate } from '../../types';

export const config: ComponentTemplate = {
  id: "spending_chart",
  name: "Spending Chart",
  description: "Visualizes expenses over time by category",
  stateId: "financial_dashboard"
};
```

He adds this block above his chart and exports the chart itself as `Component`, so that `spending_chart` reads from `financial_dashboard`.